# Timeline: Phases 5 to 9 of the Skill 9 Meta-Framework

The Skill 9 Meta-Framework is the complete workflow of the scientific-problem-selection skill in Anthropic's Bio-Research plugin. Its last five phases run in the following order, each with an estimated duration and a written product.

**Phase 5, Parameter Strategy (Skill 4), about 2-3 days.** Every project parameter is listed and labeled fixed or floating. The researcher judges whether the project is over- or under-constrained, picks a strategic fixed parameter and plans flexibility for contingencies. The product is a 2-page Parameter Strategy Document.

**Phase 6, Decision Tree Planning (Skill 5), about 2 days.** The project's decision tree is mapped, with major branch points and criteria for each decision. A Level 1 / Level 2 rhythm is established, along with protocols for getting unstuck. The product is a Decision Tree Map of 1-2 pages.

**Phase 7, Adversity Preparation (Skill 6), about 2 days.** Likely failure modes are anticipated and each is paired with an upgrade opportunity. The project ensemble, a family of related projects, is mapped, and crisis response protocols are created. The product is an Adversity Playbook of 2-3 pages.

**Phase 8, Problem Inversion Toolkit (Skill 7), about 1 day.** Three inversion strategies are reviewed and pre-planned against likely obstacles. This phase is preparatory and yields a Problem Inversion Analysis of 1-2 pages plus a quick-reference guide for crisis.

**Phase 9, Integration and Synthesis (Skill 8), about 3-5 days.** The outputs of Skills 1-7 are drawn into one cohesive narrative. The products are an Integrated Project Plan of 4-6 pages, a 3-slide presentation, a 1-page summary, a script for a 1-minute elevator pitch, and living documents such as the decision tree and risk matrix.